The model-update skill in Anthropic's anthropics/financial-services repository names three occasions for its use: after earnings, after guidance updates, and whenever the assumptions in a financial model need refreshing. Its description also lists the phrases that trigger it. These are "update model", "plug earnings", "refresh estimates", "update numbers for [company]", "new guidance" and "revise estimates", where [company] is a placeholder for the company's name.